**`isSynthetic: true` for relayed text in Claude Code**

`isSynthetic: true` is the marker that Claude Code's 2.1.332 changelog tells developers to put on relayed text. In that release, mid-turn messages sent through the SDK or `claude -p` began counting as the user's own in environments where feature flags aren't fetched, as on clouds or with telemetry off. The change applies from Opus 4.8 on.